**Encryption keys** appears on the Claude Console's Data retention page (platform.claude.com/data-controls/retention) when **Organization** is selected. A company offering Enterprise Frontier Safeguards (EFS) on Claude Platform waits for it before registering a customer-managed key or creating the workspace, whether the key is its own or a customer's. These keys are optional, and access to them can take a day longer than access to EFS. If **Encryption keys** is still absent after a day, the company asks its account team or contacts support.